A student heading home after exams finds that the class she wanted on her Indian Railways train is waitlisted. The RailCore connector for Claude checks seats and fares for a class, and when that class is waitlisted it shows confirmed options of four kinds: from a nearby halt, on another day, in another class, or on another train. She can ask about her class and compare the alternatives in the conversation.

Timing matters if she searches late at night. RailCore's seat checks pause during IRCTC's nightly maintenance, which runs from about 11:45 PM to 12:20 AM IST. After choosing, she books on IRCTC, because RailCore cannot book, cancel or pay for tickets.